Some teams retire Claude Managed Agents resources in two steps, archiving first and deleting later. For environments and memory stores, the earlier archival does not suppress the webhook for the second step. Nothing can be fetched once the resource is gone, so the notification itself is the last word, as with `agent.deleted` and `deployment.deleted`. The events to subscribe to are `environment.deleted` and `memory_store.deleted`.